An engineering manager at a logistics company is reviewing a plan to add three pieces of context handling to the team's Claude computer use agent. Before approving the work, he wants to know what it should achieve.

The three layers come from Anthropic's May 13, 2026 computer use guidance: cache breakpoints (one on the stable prefix, three on trailing tool results), a cache-aware rolling buffer that replaces old screenshots in batches, and server-side compaction (beta, automatic summarizing) with matching client-side truncation.

Anthropic says that with all three in place, a typical long-horizon session will hit the prompt cache on the vast majority of turns. Total input tokens will stay bounded well below the context window. Enough history will survive compaction events that the agent doesn't lose track of the task. The findings rest on Anthropic's internal experimentation and apply to the Claude 4.6 family and Claude Opus 4.7.